`getUsageDashboard()`, the Zoom Video SDK usage example in the partner-built Zoom plugin for Claude (anthropics/knowledge-work-plugins), does its date arithmetic with a 1-based month, obtained from `now.getMonth() + 1`. The number of days in that month comes from `new Date(year, month, 0).getDate()`. To find the previous month for comparison, it treats January separately: the month becomes 12 and the year goes back by one.

```javascript
const now = new Date();
const year = now.getFullYear();
const month = now.getMonth() + 1;
const daysInMonth = new Date(year, month, 0).getDate();

const prevMonth = month === 1 ? 12 : month - 1;
const prevYear = month === 1 ? year - 1 : year;
```